**`text` and `blob` in an MCP App download request**

`text` and `blob` are the two fields that carry file data in the `contents` of an `app.downloadFile` request, the call that an MCP App in Claude uses to save a file to the user's device. `text` is for text and `blob` is for binary data. A `blob` value must be standard base64, with no `data:` prefix.

```ts
resource: {
  uri: "file:///shopping-list.csv",
  mimeType: "text/csv",
  text: "item,quantity\nmilk,2\n"
}
```

A `blob` that isn't standard base64 makes the request malformed, and the promise rejects with a message that includes `Invalid params for ui/download-file`.